`CompactBeforeNextTurn()` was added to the tool runner of the Anthropic Go SDK in version 1.74.0, released on 2026-09-18. It came one release after version 1.73.0 (2026-09-15), which had added the `compaction` parameter and signed compaction blocks, both as beta features.

```go
CompactBeforeNextTurn()
```